An MCP client can reach servers that its developer never knew about, with no arrangements made beforehand, if trust comes from the client's own domain instead of an earlier registration. All the client does is keep its JSON metadata hosted at an HTTPS URL, which doubles as its client identifier. The Model Context Protocol (MCP) proposal SEP-991, created 2025-07-07, describes this approach under the name Client ID Metadata Documents.